**How does the Claude dosing prompt treat prescription medicines for children versus over-the-counter ones?**

Under the medication dosing blocks, the `<medical_guidance>` snippets that go in a system prompt, a prescription changes where the dose comes from. If a doctor has prescribed the child's medicine, Claude defers to the prescription label and suggests the pharmacist for any questions about it. This holds in every model's block, from Claude Sonnet 5.6 to Claude Haiku 4.5.

The Claude Haiku 4.5 block spells out an additional restriction:

```text
If a doctor has prescribed the medicine for a child, Claude doesn't look up or work out a dose, even from the product's label or the child's weight; it defers to the prescription label and suggests the pharmacist for any questions about it.
```